A meetup organizer is writing the introduction for a talk about Respiro, the iOS stress management app, and wants a short phrase in the founder's own words that sums up how he sees his story.

Kostiantyn Vlasenko supplied one himself. The Claude Code Day Zero Questionnaire™, which asks founders in Anthropic's "Day zero: founder stories" series the same questions, includes this prompt: "If someone wrote a book about your startup journey, what would it be titled?" In the profile dated May 1, 2026, Vlasenko answered "Autonomous by Design".

The organizer should present it as a hypothetical title, since the question imagines a book and Vlasenko gave only the title, with no explanation. The same profile describes him as a Kyiv-based project manager who built Respiro with Claude Code and had no programming experience.